**Q: My understanding is that FreshTrak only tracks food visits and knows nothing else about a household. Correct?**

That is out of date. Mid-Ohio Food Collective, which makes FreshTrak, built a self-sufficiency assessment in a matter of weeks. Case managers record it in the same system that carries referrals from FreshTrak Health, the platform that links clinics to the Mid-Ohio Farmacy program. The assessment captures a household's housing, income and health needs beyond the food visit. Anthropic's case study of the food bank also says health plan partners can now see whether a referral became a visit, and whether a visit became a healthier patient.